A finance systems manager is weighing which AI model to place inside multi-step approval flows. She wants to hear why another company made its choice, in the words of someone accountable for it.

Workato's reasons appear in Anthropic's case study: the company chose Claude for performance and trust. Adam Seligman, Workato's Chief Technology Officer, said Workato had found Claude "exceptional at maintaining context across complex workflows." He called it "one of the few models we trust to handle sensitive, enterprise-grade actions safely," and singled out financial approval and work with Workato Enterprise MCP servers, the managed connections between Claude and business systems. Seligman did not tie this remark to a particular Claude version, so the manager should read it as Workato's assessment of Claude from its own use.